**Troubleshooting: Unsettled Arguments About a Claude Ticket Classifier**

Teams that route support tickets with Claude sometimes disagree about quality because no one has a measurement. Three such situations each have a matching criterion.

**Situation: someone shortened the ticket context to save tokens, and nobody knows whether routing suffered.**

The relevant criterion is prompt efficiency, which assesses how well Claude performs with minimal context. It matters where minimizing token count is crucial. Measure routing accuracy while varying how much context is provided. The aim is at least 90 percent accuracy with nothing more than the ticket title and a brief description.

**Situation: a new category was added, and opinions differ on whether the classifier is picking it up fast enough.**

Look at adaptation speed, the measure of how quickly Claude adjusts to new categories or shifting ticket patterns. Introduce the new ticket types and measure the time needed to reach satisfactory accuracy on them. More than 90 percent is an example of a satisfactory level. Aim to get there within 50–100 sample tickets.

**Situation: some agents call the routing explanations helpful, and others call them irrelevant.**

Turn those impressions into an explainability score, which evaluates both the quality and the relevance of the explanations that Claude gives for its routing decisions. Have human raters score the explanations on a scale such as 1–5, and aim for an average of 4 or higher. Five explanations rated 5, 4, 4, 3, and 5 average 4.2, which meets that goal.

| Criterion | How it is tested | Aim |
|---|---|---|
| Prompt efficiency | Vary the context | At least 90 percent on title and brief description |
| Adaptation speed | Add new ticket types | Within 50–100 sample tickets |
| Explainability score | Human ratings | Average of 4 or higher on a 1–5 scale |